Prophecy DataGPT, a Claude plugin, keeps data work built by business teams governed, Prophecy says. The company spells out what it means by governed in three parts: the work is traceable to its source, it is separated by team, and access is granted by invite or by domain. This claim is aimed at data teams and IT.